**Q: We're a Zoom ISV partner, and I'd like a walled-off environment with several users to test against. Is there such a thing, and how would we get it?**

There is, and it is called the Zoom Developer Sandbox. According to the testing guide in the Zoom plugin for Claude, found in Anthropic's knowledge-work-plugins repository, ISV partners can request sandbox accounts by contacting the Zoom partnership team. What you get is an isolated test environment with multiple test users.

The guide describes this option as one for ISV partners. The alternatives it lists are using your own Zoom account for initial development, or creating test users through the Zoom API with an admin account.